A Python developer building a warranty-review tool asks Claude four unrelated questions about one record in a single growing conversation, and each answer waits for the previous one.

On the Claude Messages API, he can send each question to a subagent: a separate request with its own `messages` array and a short system prompt. The main agent, called the orchestrator, then receives the joined answers in one user turn and makes the final decision. Below, `ask(system, messages)` stands for his own function that sends one request and returns the reply text; `RECORD` and `QUESTIONS` are his data.

```python
from concurrent.futures import ThreadPoolExecutor

def subagent(question):
    messages = [{"role": "user", "content": f"{RECORD}\n\n{question} Answer in one terse line."}]
    return ask("You are a claims assistant.", messages)

with ThreadPoolExecutor(max_workers=len(QUESTIONS)) as pool:
    answers = list(pool.map(subagent, QUESTIONS))

findings = "\n".join(f"{q}\n{a}" for q, a in zip(QUESTIONS, answers, strict=True))
messages = [{"role": "user", "content": f"{RECORD}\n\nSubagents' findings:\n{findings}"}]
```

The parallel stage lasts as long as its slowest subagent.